**When Claude Code flags the sign-in that would send a session's history**

Claude Code has a message that names the sign-in a session began with and then warns about how the present run would send that session's history. Its opening reads:

```text
This session was started with <sign-in>, and this run would send its history using
```

If you see those words, the relevant topic is a flag, and its name is `--allow-account-switch`.